**Q: Is it right that Inscribe got fraud reviews down from half an hour to about a minute and a half?**

Yes, in the client examples that Anthropic cites. Inscribe uses Claude to power its AI Risk Agents, which handle automated fraud detection and risk assessment in financial services. Anthropic's guide "Building effective AI agents" says these agents reduce fraud review time by 20x, from 30 minutes to 90 seconds, while increasing output by 70x. The guide presents the numbers as coming from client examples, and it features Inscribe as its vertical spotlight on financial services.